**Replacing a hand-kept list of things already approved**

Translators at Noor's localization agency keep approving the same kind of action from their Claude agent. To spare them, Noor began storing past approvals in her own lookup table, and it is getting messy.

The Claude Agent SDK has a built-in way to approve and remember. The third argument of the approval callback (`options` for TypeScript's `canUseTool`, `context` for Python's `can_use_tool`) carries `suggestions`, an array of ready-made `PermissionUpdate` entries, which are proposed permission rules. To apply one, echo it back in the allow result's `updatedPermissions` field, named `updated_permissions` in Python. Matching calls then skip the prompt.

```typescript
// Inside canUseTool, with suggestions taken from the third argument
const persist = suggestions.filter((s) => s.destination === "localSettings");
return { behavior: "allow", updatedInput: input, updatedPermissions: persist };
```

In TypeScript, Noor should skip the always-allow choice when a request's options carry `suppressAlwaysAllowRule: true`, a hint requiring Agent SDK v0.3.268 or later.